**Once Claude Tag publishes a page, I have to go back to Slack for every edit, right?**

Not for pages it published from a Slack channel or a thread in a channel. Claude keeps watching those pages for comments. Open the page, start a comment on the part you want changed, and either send it with **Send to Claude** or mention `@claude` in it:

```text
@claude the churn figure in the summary table is from July. Pull the August number and update the chart to match.
```

Sending a comment to Claude requires that you can post in the source Slack channel. The exception is a page Claude published in a direct message: for that one, ask for changes in the conversation where the page was made.